`defer_loading: true` leaves the prompt cache intact in the Claude API. A tool marked this way is withheld from the initial system prompt, and when tool search loads it later in the conversation, a cache entry that already exists isn't invalidated. Breakpoints need the right home, though: if some tools in the request defer and others don't, attach this property to one that doesn't.

```json
"cache_control": { "type": "ephemeral" }
```

A single tool can't be deferred and carry `cache_control` at once.